A wedding planning assistant sends Claude a venue directory, a style questionnaire and the couple's chat so far. One engineer wants the repeated text reused with no bookkeeping. Her colleague wants to choose precisely which part is reused.

Prompt caching on the Messages API serves both, and the position of the `cache_control` field picks the mode. Set once at the top level of the request, beside `model` and `messages`, it enables automatic caching: the system applies the cache breakpoint (the point where the cached prefix ends) to the last cacheable block. Placed directly on individual content blocks, it creates explicit cache breakpoints, which give fine-grained control over exactly what gets cached.

The first engineer therefore passes `cache_control={"type": "ephemeral"}` as a top-level argument in Python. The second puts `cache_control` on the content block that ends the venue directory.